An online ticketing company keeps its web frontend and its booking service in separate GitHub projects. Renaming a field means touching both, so an engineer has been running two agent sessions and copying notes between them.

One Claude Managed Agents (beta) session can hold both codebases. Multiple repositories per session are supported: the `resources` array passed to `sessions.create()` takes one `github_repository` entry per repo, and each entry is cloned into the session container before the agent starts.

With the Python SDK:

```python
import os

session = client.beta.sessions.create(
    agent=agent.id,
    environment_id=env_id,
    resources=[
        {"type": "github_repository",
         "url": "https://github.com/owner/frontend",
         "authorization_token": os.environ["GITHUB_TOKEN"]},
        {"type": "github_repository",
         "url": "https://github.com/owner/booking",
         "authorization_token": os.environ["GITHUB_TOKEN"]},
    ],
)
```

Each repository defaults to its own path, `/workspace/<repo-name>`, so these two land at `/workspace/frontend` and `/workspace/booking`.